"Transcribe an audio file with Deepgram & use Anthropic to prepare interview questions!" is a Python notebook in the Claude Cookbook, published on April 10, 2024. It demonstrates a pipeline with two stages. In the first stage, Deepgram, a speech-to-text service, transcribes a prerecorded audio file and the result is saved as JSON. In the second stage, the notebook sends the transcript text to Claude through the Anthropic Python SDK and gets back a suggested set of interview questions based on what was said in the recording.